**What retrieval tools does the Cube MCP server give Claude?**

Ten tools whose names start with `get_` appear in the Cube Software listing on the Claude marketplace. They belong to the Cube MCP server, which connects Claude to a customer's data in the Cube financial planning platform:

- `get_change_history`
- `get_chart_of_accounts`
- `get_dashboard`
- `get_dimension_children`
- `get_drilldown_data`
- `get_financial_slice_of_data`
- `get_formula_syntax`
- `get_planning_table_data`
- `get_planning_table_schema_options`
- `get_widget_settings_schema`

A separate group of tools prefixed with `list_`, such as `list_companies`, is shown alongside them, as are creation tools such as `create_formula`.